**How do I log in so Claude can reach my Shippo account? Every time I use it?**

Only once. Users of the Shippo connector for Claude sign in a single time with Shippo over OAuth, a standard way of authorizing one application to access an account held with another service. The sign-in is with Shippo because the connector works against your Shippo account: comparing rates, buying or refunding labels, tracking packages, and its other shipping tasks all run there. The connector's page in the Claude marketplace has an "Add to Claude" link.